**compliance-tracking**

`compliance-tracking` is the skill in the Operations plugin for Claude that tracks compliance requirements and audit readiness. Its marketplace description lists trigger phrases, meaning words in a user's request that call for the skill. They include "compliance", "audit prep", "SOC 2", "ISO 27001", "GDPR", and "regulatory requirement".